# How to start a task and watch its workflow runs in Python (Managed Agents)

You have a Claude Managed Agents session (beta) whose agent can use dynamic workflows, meaning it can start runs for work with many pieces. The Python SDK adds the `managed-agents-2026-04-01` beta header to `client.beta.sessions.*` calls for you.

**1. Enter the stream, then send.** The event stream is a context manager. Open it first, and send the request text (`task`) from inside the `with` block.

**2. Iterate and match.** Loop with `for event in stream:` and dispatch on `match event.type`.

```python
open_runs: set[str] = set()
with client.beta.sessions.events.stream(session.id) as stream:
    client.beta.sessions.events.send(
        session.id,
        events=[{"type": "user.message", "content": [{"type": "text", "text": task}]}],
    )
    for event in stream:
        match event.type:
            case "workflow_run.created":
                open_runs.add(event.workflow_run_id)
            case "workflow_run.status_ended":
                open_runs.discard(event.workflow_run_id)
            case "session.status_idle":
                if not open_runs and event.stop_reason.type == "end_turn":
                    break
            case "session.status_terminated":
                break
```

**3. Add custom tools if the agent has any.** For an `agent.custom_tool_use` event whose `evaluated_permission` is `"allow"`, run your own function, for example `result = call_tool(event.name, event.input)`, which returns text. Send the reply through `client.beta.sessions.events.send`, quoting the calling event's ID:

```python
{"type": "user.custom_tool_result",
 "custom_tool_use_id": event.id,
 "content": [{"type": "text", "text": result}]}
```

The server can refuse a late answer with a 400, so catch `anthropic.BadRequestError` around that send. Calls marked `ask` need their own branch, which must never allow every call.

**4. Fill in the remaining idles.** The skeleton waits at any idle other than `end_turn` with no open run. Put your handling for the `budget_reached` and `retries_exhausted` stop reasons in the `session.status_idle` case, because nothing else in the loop reacts to them.